**Five error variants that end in `_not_found_error`**

Among the 14 variants that the Anthropic Terraform provider uses for a paused deployment's failed-run error, five are "not found" errors. Their names refer to a vault, a skill, a session resource, a file and an environment, giving `vault_not_found_error`, `skill_not_found_error`, `session_resource_not_found_error`, `file_not_found_error` and `environment_not_found_error`. In the `anthropic_beta_deployment` data source, their parent attribute is `paused_reason.error.error`.

```text
paused_reason.error.error
  vault_not_found_error
  skill_not_found_error
  session_resource_not_found_error
  file_not_found_error
  environment_not_found_error
```